**Q: Reading my Claude agent's logs, I see the same pattern all day: fetch a product, check its stock, fetch the next product, check its stock. Tiny calls, over and over. Does any feature target this?**

Consider programmatic tool calling. Repetitive chains of small tool calls that could run as a single batch are the signal for it on the Claude API.

Right now each call is its own roundtrip, a `tool_use` block followed by a `tool_result` block that stays in the history. With programmatic tool calling, Claude writes one code block that makes those product and stock calls, and Anthropic's code execution sandbox runs it. The intermediate results stay out of the conversation history. The condition to check is whether the chain can run as one script.